**My audit found nothing. Did I waste the week?** *Claude Mythos 5.1, thinking was replayed on most turns, zero drops. It feels odd to hand in a report without fixes.*

That result counts as a success. When the tested slice replayed thinking on most turns and nothing was dropped, a preserved-thinking migration report can close with "no changes recommended", stated plainly. The condition matters: the slice must actually have sent thinking blocks back to the Claude API on most turns.

That entry goes in the last section, "Next step / approvals needed". In reports with open work, the same section asks for what is outstanding, for example a measurement budget or an eval prerequisite. Directly before it sits the section recording where the production setting, the CI replay and the alert were set.